Beta headers play no part in mid-conversation system messages, the `{role: "system", ...}` entries appended to `messages`, in the Claude API TypeScript SDK. The request is an ordinary call to `client.messages.create`. Availability is decided by the model, and an unsupported model returns a 400.

```typescript
// No beta header needed.
const response = await client.messages.create({
  model: MODEL_ID, // must support mid-conversation system messages
  max_tokens: 16000,
  messages: [
    { role: "user", content: userMessage },
    { role: "system", content: "Terse mode enabled - keep responses under 40 words." },
  ],
});
```